**Q: If setup fails while I'm replacing our Claude Enterprise MCP tunnel's CA, won't the daily renewal flag it by tomorrow?**

It won't. The daily renewal doesn't report the problem until 30 days before the proxy's current server certificate expires. Until that certificate expires, the proxy keeps serving it, so the failed setup stays hidden.

Treat a setup error during replacement of a setup-created certificate authority (CA) as a stop: correct the error and run setup again before you take the next step. By that point the stored CA has been deleted, and nothing can renew the server certificate until setup passes.